Until now, a ferry-schedule assistant running on the Claude API has had no skill file at all. This round's idea is to add one. The developer wonders how to record a change to something that did not exist yesterday, and how to back it out if the score drops.

In eval hill-climbing, where each round changes a Claude-powered app and re-scores it on a fixed eval, every change is saved as a diff in `vN/change.patch`, with `vN/` being that round's directory. The patch is the round's record of what was altered, and it allows a clean revert. A brand-new artifact has no prior version to compare with, so the diff is taken against `/dev/null`:

```diff
--- /dev/null
+++ skills/ferry.md
@@ -0,0 +1 @@
+Give the last return sailing with every outbound answer.
```

Reverting that patch removes the new file.